# Worked Example: Matching a Request to Linear Connector Tools

The Linear connector, which the Claude marketplace on claude.com offers through an "Add to Claude" option, lets a user handle Linear issues, projects and team workflows in natural language. This exercise takes one such request and matches each part to the connector's tools, its named operations. The matches rest on the tool names alone.

**The request:** "Show me my issues and our cycles. Then open a new issue for the login bug, check who is in Linear, and leave a comment saying the fix is under review."

**Part 1: the user's own issues.** The closest name is `list_my_issues`. The connector also has `list_issues` and `get_issue` among its issue tools.

**Part 2: cycles.** One tool covers this subject, `list_cycles`.

**Part 3: the new issue.** Here `create_issue` is the match, and `update_issue` would match a later change. For statuses and labels, the related tools are `list_issue_statuses`, `get_issue_status` and `list_issue_labels`.

**Part 4: people.** Users are covered by `list_users` and `get_user`. Had the request asked about teams, the corresponding pair would be `list_teams` and `get_team`.

**Part 5: the comment.** Comments have two tools. `create_comment` fits this part of the request, while `list_comments` would fit a request to see existing comments.

The full request therefore touches four of the connector's subject areas, namely issues, cycles, users and comments, and it matches five tools: `list_my_issues`, `list_cycles`, `create_issue`, `list_users` and `create_comment`.